The vault actions on Claude Platform on AWS are AWS IAM actions prefixed with `aws-external-anthropic`. Four of them cover one route each:

| Action | Route |
| --- | --- |
| `CreateVault` | `POST /v1/vaults` |
| `ListVaults` | `GET /v1/vaults` |
| `ArchiveVault` | `POST /v1/vaults/{id}/archive` |
| `DeleteVault` | `DELETE /v1/vaults/{id}` |

`UpdateVault` is broader. It authorizes `POST /v1/vaults/{id}` together with the routes under `/v1/vaults/{id}/credentials` that create, update, archive, or delete a credential.